Yusuf edits his Ruby weather server, starts his chatbot again, and is told that the other program has gone away. He can't tell whether the fault lies in the chatbot or the server. In the Ruby client from the Model Context Protocol (MCP) "Build an MCP client" tutorial, two error messages share the same remedy: `Server process has exited` and `Failed to write to server process`.

For either one, he should check the server path that he passed to `client.rb`, then run the server command directly to see whether it starts. If his usual command is `bundle exec ruby client.rb ./server/weather.rb`, he leaves the client out and runs the server script on its own with `ruby`. A different message, `Failed to spawn server process`, points instead to a `ruby`, `python3` or `node` command that isn't available.